**Haiku 5.5 input cost. Where's the threshold, and does exactly 100k count as over?**

Claude Haiku 5.5 has two input rates, and the line between them is a prompt length of 100,000 tokens:

| Prompt length | Input price per million tokens |
| :--- | :--- |
| Up to 100,000 tokens | $0.10 |
| Over 100,000 tokens | $0.50 |

A prompt of exactly 100,000 tokens falls under "up to 100,000," so it gets the $0.10 rate. The $0.50 rate, five times higher, is for prompts that exceed that length. As an example of the lower tier, an 80,000-token prompt costs $0.008 in input on Claude Haiku 5.5.